Julian Njoroge was accepted for six free months of Claude and is now planning his budget. He had a paid Claude plan before, while his co-maintainer Lucy was on the free plan. Both want to know what happens when the gift runs out.

Under Anthropic's Claude for Open Source Program, the complimentary Claude Max 20x subscription ends at the close of the 6-month period, and Anthropic emails the participant before it does.

What follows depends on the starting point. For Julian, his earlier paid plan resumes at its prior plan and rate unless he cancels, so he should cancel if he doesn't want it back. Lucy had no paid plan, so her account returns to the free plan.